`_request_id`, found on response objects in the Anthropic Python SDK, is a public property even though its name begins with an underscore. Application code that calls the Claude API can read it directly. It holds the value of the `request-id` response header, which is worth logging when you report failures to Anthropic.

```python
message = client.messages.create(...)
print(message._request_id)  # public property, despite the leading underscore
```